Amara met a promising prospect on Monday afternoon and has a draft pitch by Tuesday morning. She is tempted to email it immediately, and she also wonders how long she can reasonably wait.

The investment-proposal skill in Anthropic's anthropics/financial-services repository, part of the meeting-prep-agent plugin, has a note on each point. One is a requirement: "Compliance must review before presenting to prospects". The draft therefore goes to her compliance reviewers before the prospect sees it. The other concerns timing: "Follow up within 48 hours with the proposal and a clear next step". Taken together, the notes mean that Amara should send the draft for compliance review right away, so that the reviewed proposal can go out within the 48 hours. Her message should also state one clear next step for the prospect.